Some clients at one law school clinic arrive with an immigration problem and an eviction notice at once, and the supervising professor worries that setup will force her to pick a single specialty. Part 1 of the cold-start interview in Anthropic's legal-clinic plugin allows several. It asks for the clinic's practice area or areas from this list: immigration, housing, family law, consumer protection, criminal defense, civil rights or other. The skill notes that many clinics handle overlapping issues, so she can name both immigration and housing.

The answer feeds two commands, `/client-intake` and `/draft`. Each practice area has its own intake template and document templates, so this answer is the key that switches the plugin between, for example, an immigration-clinic workflow and a housing-clinic workflow.